Putting a plain text document or a PDF directly in a Claude Messages API request for citations takes three keys in the `document` block's `source`: one for the kind of source, one for the format, and one for the payload. A PDF pairs `"base64"` with `application/pdf` and its encoded bytes, while plain text pairs `"text"` with `text/plain` and the raw string. The format key is `media_type` and the payload key is `data`. In Python, with `pdf_base64` holding the encoded PDF:

```python
{"type": "base64", "media_type": "application/pdf", "data": pdf_base64}
{"type": "text", "media_type": "text/plain", "data": "Doors close at six."}
```